It is Amara's first week as a junior marketer at a nonprofit. The team uses a Markifact plugin inside Claude, and she doesn't yet know what it can run, how to pick the right account, or what to do with files.

The piece meant for her is the `getting-started` skill, included in the Google Analytics by Markifact plugin from the Claude marketplace. Its description says it teaches how to use the Markifact plugin to discover and run marketing operations, to select connections and accounts, and to work with files. Those three topics line up with her three gaps. The description also states when to use it: for onboarding, or for guidance on the plugin's workflow. That makes it relevant on her first day and again later if she forgets a step.